"Why does our weather app make so many trips to the server?" a mobile team lead asks after watching the traffic logs. He wants every review of the data layer to ask the same questions. Anthropic's article "Using CLAUDE.md files" (November 25, 2025) shows an example custom slash command for Claude Code, a reusable prompt stored as markdown in `.claude/commands/`. In that file, `performance-optimization.md`, the network and I/O checks read:

```markdown
### Network & I/O
- Excessive API calls (missing request batching)
- No response caching strategy
- Large payloads without compression
- Missing CDN usage for static assets
- Lack of connection reuse
```

Saved under that name, the file becomes `/performance-optimization`. Running it directs Claude to look for unbatched API calls, absent response caching, uncompressed large payloads, static assets served without a CDN, and connections that are not reused.